To control truncation when Claude views large files through the Messages API, a developer sets the optional `max_characters` parameter on the text editor tool. The parameter arrived on July 28, 2025, together with some fixes, in version `text_editor_20250728`, and it works only with that version and later ones. Apart from those fixes and the new parameter, the version matches its predecessor, `text_editor_20250429`. The entry in the request's `tools` list looks like this in JSON:

```json
{
  "type": "text_editor_20250728",
  "name": "str_replace_based_edit_tool",
  "max_characters": 10000
}
```